**I assumed I could redact the newest version of a memory to blank out what it currently says. Isn't that how it works?**

No. In Claude Managed Agents memory stores (beta), a version that is the current head of a live memory, meaning the latest version of a memory that still exists, cannot be redacted. It has to stop being the live head first. Either write a new version or delete the memory, and then redact the old version. In Python, with `version_id` holding the ID of the version to scrub:

```python
client.beta.memory_stores.memories.update(
    mem.id,
    memory_store_id=store.id,
    content="Replacement text.",
)
client.beta.memory_stores.memory_versions.redact(
    version_id,
    memory_store_id=store.id,
)
```

Deleting the memory doesn't remove its versions, so on that route the redact step is still what scrubs the content.